On Monday, Devon picked up a server-side Claude Code conversation in Claude Desktop. On Wednesday, he added a few turns to it from a terminal on the server, and later he found those turns on his laptop as well.

This is how `/resume` behaves for sessions saved on a Linux or macOS SSH host when Claude Desktop uses Amazon Bedrock. After the session is resumed, the copy on the device follows the host's file. Whatever anyone adds to that conversation in a terminal reaches the device too, and Claude Desktop doesn't check it.

The copy is also readable by other Claude Code sessions on Devon's laptop, whether they run in Claude Desktop or in a terminal, under whatever provider or sign-in they use. The conversation can leave Amazon Bedrock by that route. Deleting the session in Claude Desktop stops the copying and removes the device's copy.